**Sessions and agents work fine in my Python SDK, but `client.beta.deployments` doesn't exist. How do I create a scheduled Claude Managed Agents deployment?**

Your installed version probably predates the feature. Deployments, which run an agent on a schedule, arrived later than the rest of Managed Agents, so an SDK can lack `client.beta.deployments` and `client.beta.deployment_runs`, and the `ant` CLI can lack `ant beta:deployments`. Check the Python SDK with:

```python
hasattr(client.beta, "deployments")
```

For the CLI, run `ant beta:deployments --help`. When support is missing, send raw HTTP to `POST /v1/deployments` with the `managed-agents-2026-04-01` beta header. Leave a note in the code marking which parts can become SDK calls after you upgrade.